A deputy head has advertised a physics post twice without success, and staff are nervous that AI is being brought in to replace them. Anthropic's RileyBot case study acknowledges the pressure: many schools struggle to find qualified teachers for subjects like physics and computer science, while others face budget constraints that limit individual support. Adam Webster, architect of RileyBot, the Claude-powered assistant for K-12 students, sees AI as part of the solution: "This isn't about taking jobs—it's about filling huge gaps in education." He also frames it as a duty, saying children "will never know life without AI" and that schools have a responsibility to introduce them to it in a way that teaches good habits and shows what responsible use looks like.